A logistics company froze its route-planning agent after it rewrote the wrong configuration files. The cause is fixed, the pre-flight checks are done, and the team wants the agent accepting work again.

On a self-hosted Claude Managed Agents server, the operation that lifts a pause is called unpause. The SDK and the `ant` CLI have no pause method, so this is an HTTP request containing the agent's ID:

```bash
curl "$ANTHROPIC_BASE_URL/v1/agents/agent_local_011CYm1BLqPXpQRk5khsSXrs/unpause" \
  -sS \
  --fail-with-body \
  -X POST \
  -H "x-api-key: $ANTHROPIC_API_KEY" \
  -H "anthropic-version: 2026-10-21" \
  -H "anthropic-beta: managed-agents-2026-04-01"
```

Here `$ANTHROPIC_BASE_URL` points at the team's own server, and `x-api-key` holds the server API key. With a single sign-on token, `Authorization: Bearer $ANTHROPIC_AUTH_TOKEN` replaces that header. The response is the agent object, and its `status.type` is `active`.